**Q: Hi all, first MCP server here! It runs over stdio and I'd love to see what it's doing while I debug. Should I hook up the protocol's Logging feature?**

For a new server, you should skip it. Logging was deprecated in Model Context Protocol (MCP) specification revision `2026-07-28` by SEP-2577, and new implementations SHOULD NOT adopt a Deprecated feature. The migration path has two parts: log to `stderr` for stdio transports, and use OpenTelemetry for observability. Since your server runs over stdio, writing your debug messages to `stderr` is the route that fits.

Logging remains in the specification for now, with earliest removal in the first revision released on or after 2027-07-28. Servers that already use it SHOULD migrate before that point, although the actual removal may happen later.